Engineers at a manufacturing company complain that Claude Desktop can't look up current information about parts suppliers. Their administrator deployed Claude Desktop on third-party (3P) with Amazon Bedrock as the inference provider.

The cause is the provider. Web Search is normally executed by the inference provider, and Amazon Bedrock does not offer it natively. The fix is the built-in web search, a bundled `websearch` server that the administrator adds to `managedMcpServers`. It runs search in the desktop app itself, so it works on every inference provider, Bedrock included.

```json
{
  "managedMcpServers": [
    {
      "name": "Web search",
      "server": "websearch",
      "provider": "tavily",
      "headersHelper": "/opt/org/bin/tavily-headers",
      "toolPolicy": { "web_search": "allow" }
    }
  ]
}
```

Here Tavily is the search vendor, and `headersHelper` points to an executable that prints the vendor's auth header. The path shown is for macOS and Linux.